**I'm rolling out Claude Code policy company-wide and annotated my JSON with // comments for the other admins. Do I just drop it on each machine?**

Strip the comments first. Claude Code doesn't accept comments in a settings file, so your managed settings, the organization-wide configuration that administrators control, have to be plain, valid JSON.

A file on each machine is one of three delivery routes. You can deploy it as `managed-settings.json`, push the same JSON through MDM, or enter it in server-managed settings, meaning the claude.ai console. A comment-free file can be as small as this:

```json
{
  "cleanupPeriodDays": 7
}
```

If the annotations help your fellow admins, keep them in a separate copy and deploy only the clean version.